Can a spending cap be attached to a Claude Managed Agents (beta) session that was already created without one? No. The limit has to be picked up front and sent with the request that creates the session. For C# developers, this means filling in the `Budget` property when calling `client.Beta.Sessions.Create`. The line below, placed in that request next to `Agent` and `EnvironmentID`, caps the session at 25 US dollars, since the amount counts cents.

```csharp
Budget = new() { MaxListCost = new() { Amount = "2500", Currency = "USD" } },
```